Tests for a beekeeping-supply advisor treat a successful agent creation as proof that its web settings are good forever. Weeks later a customer's question gets no answer: the run stopped just as it was about to look something up.

In Claude Managed Agents, acceptance at create time is not final. A session validates the configuration of `web_search` or `web_fetch` again when it first initializes that tool. If a setting that passed earlier is no longer valid, the session emits a `session.error` event and its status becomes `idle`. No retry follows.

The application should therefore listen for `session.error` on its sessions and treat it as needing action, since waiting changes nothing. Recovery means correcting the setting through a session tools update, updating the agent as well so new sessions get the fix, and then sending a new `user.message`.